**What input ceilings should my request builder know about for tool search?**

*Writing a wrapper around the Claude API and want the hard numbers in one place.*

The tool search tool has two input limits. The first covers the catalog you send: one request can hold at most 10,000 tools marked `defer_loading: true`, the flag that keeps a definition out of context until a search finds it. The second covers the search input that Claude writes: a regex pattern may be up to 200 characters, and a BM25 query up to 500 characters.

Your wrapper can check the deferred-tool count before sending. An over-long regex pattern shows up during execution instead, as a 200 response whose `tool_search_tool_result` carries the error code `invalid_tool_input`.